**When Claude Code picks the wrong skill**

If Claude loads an unsuitable skill in Claude Code, or overlooks one that fits the task, check how the skills are described. Selection works by comparing the task with each skill's description, so unclear wording or several similar descriptions can cause either mistake. To direct Claude to one particular skill, call it by name with the slash form `/<name>`, such as `/code-review`.